**`ToolUseBlock` logging in the Python Claude Agent SDK**

`ToolUseBlock` represents a tool call and exposes `block.name` and `block.input`. It is found by checking `isinstance(message, AssistantMessage)` and looping over `message.content`. The final answer is `message.result`, read when the message is a `ResultMessage` whose `subtype` is `"success"`. All three classes are imported from `claude_agent_sdk`.

```python
from claude_agent_sdk import query, ResultMessage, AssistantMessage, ToolUseBlock

async def log_calls(prompt, options):
    async for message in query(prompt=prompt, options=options):
        if isinstance(message, AssistantMessage):
            for block in message.content:
                if isinstance(block, ToolUseBlock):
                    print(f"[tool call] {block.name}({block.input})")
        elif isinstance(message, ResultMessage) and message.subtype == "success":
            print(message.result)
```